**Is it safe to run Claude for Word on a file someone emailed me?**

*It's only a Word document, and I skimmed the text and saw nothing odd. What could go wrong?*

Use Claude for Word only with trusted documents. Files from external sources, such as downloaded templates, counterparty files, or files shared via email, can contain hidden instructions. This is called prompt injection: malicious instructions placed in document content to trick Claude into unintended actions. They can manipulate the add-in into extracting data, modifying records, or performing destructive actions. Skimming the body is not enough, because such instructions can be hidden in text, comments, tracked changes, headers, and footers.